**Q: I found a listing in the MCP Registry that looks malicious. Is opening a GitHub issue enough?**

An issue is only half of it. Reporting a spam or malicious server listed in the MCP Registry, the Model Context Protocol service at `https://registry.modelcontextprotocol.io` (currently in preview), takes two steps, and both are needed:

1. Report it as abuse to the underlying package registry, such as NPM, PyPI or DockerHub.
2. Raise a GitHub issue on the registry repo, `modelcontextprotocol/registry`, with a title that begins `Abuse report: `.

For a malicious server packaged on PyPI, for instance, you would file an abuse report with PyPI and also open the issue. A security vulnerability in the registry itself follows a different route: the MCP community SECURITY.md.